A team building a warehouse restocking planner shares a Claude Platform workspace with several other projects. An admin sometimes changes the workspace's default for where model requests run, and the team wants its planner to stay on one fixed choice instead of following along.

On Claude Managed Agents (beta), the team can pin the inference geo on its agent, the versioned configuration behind each session. The pin is the `inference_geo` field, which goes next to `id` in the object form of `model`. It takes one of two values, `"us"` or `"global"`:

```json
{"id": "claude-opus-5-6", "inference_geo": "global"}
```

Leaving the field unset explains what the team saw before. Without a pin, every model request uses whatever the workspace's default inference geo is at the moment that request is served. The pinned value still has to be permitted by the workspace's `allowed_inference_geos` list.